**Q: I heard the Zoom Windows Meeting SDK can cut people out of their backgrounds. I'd like to put attendees in my own virtual scene, and I assume any participant's app can switch that on?**

The feature exists, but it is not open to every participant. It is called alpha channel mode, and it supplies a mask for removing participant backgrounds, which is useful for rendering participants in custom virtual environments. The Zoom plugin's raw video capture guide lists two requirements. The user who enables it must be the meeting host and must have a raw streaming token, and the mode is used together with raw data capture, meaning the app is receiving raw video frames from the meeting.